**Does Bedrock remember my previous Claude calls?**

*Q: I assumed Amazon Bedrock keeps some kind of session for Claude, the way a chat app does. My second call acts as if the first never happened. Is there a session setting I missed?*

You didn't miss a setting; that behavior is how the service works. Amazon Bedrock and Claude do not store any messages. The prompts you send are not kept, and the responses you get back are not kept either. Every API call is completely independent of the calls before it, so a second request knows nothing about the first unless your own code includes the earlier exchange. To continue a conversation, keep the history in your application and send it along with each new request.